# Troubleshooting: the Claude API rejects a request feature

When a Claude model refuses a request, the `capabilities` object returned for that model by `GET /v1/models` (List Models) often explains why. Find the model's entry in `data` and check the matching field.

**Symptom: a 400 after adding async tools.**
Read `capabilities.async_tools.supported`. Async tools means three things: the `wait_20261101` tool, a `tool_result` whose `status` is `running`, and later results for the same tool call. If the flag is false, using any one of the three produces a 400 from that model. Remove all three or choose a model where the flag is true.

**Symptom: a 400 when turning thinking off.**
Two thinking types switch thinking off: `disabled`, and `between_tools`, which also returns short progress updates between tool calls as thinking blocks. Check the entry you sent under `capabilities.thinking.types`. False means that this model answers that type with a 400. If it is true, look for another cause, for example an effort level the model does not allow with thinking off. On a model that does not support thinking, `disabled` is true.

**Symptom: web search or code execution is rejected although `server_tools.supported` is true.**
There are three things to check:

1. The overall flag is true when at least one of the two server tools is supported. Read `server_tools.web_search` or `server_tools.code_execution` individually.
2. Each individual flag is true when the model supports at least one version of the tool, which may not be the version you sent.
3. A supported tool can still be rejected for your organization, for example when an admin has turned web search off.